Running the same Mythos model on Amazon Bedrock and on Amazon Bedrock (bedrock-runtime), with long responses that pause and resume on both, leaves one candidate. The two model lists for the Resumable Messages beta on the Messages API overlap in a single Mythos version, Claude Mythos 5.1. Both offerings exclude AWS GovCloud from the beta, and the bedrock-runtime side accepts it only through InvokeModel, with Converse unsupported.